"Injection vulnerabilities" is the last of the common issues in the scripts README of the plugin-dev toolkit's hook-development skill. Its guidance for Claude Code hook scripts has four parts: always quote variables, writing `"$variable"`; use `set -euo pipefail`; validate all input fields; and run the linter, `hook-linter.sh`, to catch issues.

```bash
./hook-linter.sh my-plugin/scripts/my-hook.sh
```